# Whiteboard interview: a turn stops and there is no token

**Prompt.** A travel-planning app calls the Claude API with Resumable Messages (beta), in which a resumption token lets a later request resume a turn. A response comes back without a token that the app can use. What should the app do?

**What a strong candidate asks first.** How did the turn stop? The tokenless recovery options apply to an unfinished turn. A stop of `end_turn` or `tool_use` has separate steps of its own.

**Follow-up: the app saved an older resuming request from this turn.** It can send that request again with the token and blocks it originally carried, and throw away every response that came after it. Good candidates add both limits: the option lasts only until that older token expires, and server tools can run a second time.

**Follow-up: nothing usable was saved.** One choice is to start again. The request goes out with no token and none of the turn's blocks, and the app clears the turn's output from the screen. The other choice is to ask Claude to continue in a new `user` message, after preparing the turn.

**Follow-up: the context window is full.** The conversation has to be shortened, and then the turn starts again.

**Follow-up: the conversation lives on a message thread.** Recovery then takes a new create request holding the full conversation. The exception is a request that only adds a `user` message. If that request returns `thread_not_found`, the app sends the full conversation in a new create request after all.